One value, identical across all self-hosted Claude Managed Agents servers, can ride in the body of a model call. Being shared, it doesn't identify a deployment, a user, or a session. It still lets Anthropic count usage when the call reaches Anthropic, even with the `User-Agent` header removed by a proxy. You can send your own identifier in its place by setting `inference.metadata.user_id`, wherever the server sends the field. The field is `metadata.user_id`, and the shared value is `cma-server`.